**Scenario: picking up an interrupted hill-climb**

A developer stops work after the fourth round of an eval hill-climb and resumes in a fresh session the next morning. The hill-climb (`/claude-api hillclimb`) is a loop that edits a Claude-powered app and re-runs a fixed eval, and the new session has to learn where that loop stands from what is on disk.

The first stop is `narrative.md`. The developer's setup has no full report viewer, so the session opens the file itself. With the full viewer, the same content would appear in the NARRATIVE panel. The file is kept current so that a user or a resumed session can read the state of play in a single screen.

At the top sits the current status table. Beneath it is one short paragraph, written by the model, that serves as a running executive summary. It covers every harness change so far and its effect, names the variant that is winning, and explains the win in terms of those changes. Its raw material is all of the `vN/change.md` rationales and all of the `vN/summary.json` results, where `vN/` is the directory for round N.

There is no older text to scroll past. The file is replaced wholesale after each scored round, because it is a snapshot of the story and not an append-only log.

Next the session reads `_state.json`. The round number says 4, while `best` points to round 2. The two values are consistent. The round number advances after every scored round, and `best` moves only when a round's test score beats the current best. Rounds 3 and 4 did not beat it.